Where does the word "Hello" show up when Claude streams it through the Messages API over raw HTTP? It is not in the event that opens the block, since `content_block_start` carries `"content_block":{"type":"text","text":""}`. It is also absent from the closing event, `{"type":"content_block_stop","index":0}`. The word arrives between them, in the `text` field of a `delta` whose type is `text_delta`. The Server-Sent Event that carries such a delta is `content_block_delta`:

```
event: content_block_delta
data: {"type":"content_block_delta","index":0,"delta":{"type":"text_delta","text":"Hello"}}
```